Miriam leads a small research group at a drug development company and already does much of her reading and analysis in Claude. She wants to know whether she can reach AI tools made specifically for biological work from inside Claude.

The Claude marketplace lists a connector called Owkin, with the short description "Interact with AI agents built for biology." The listing page has an "Add to Claude" button, which Miriam would use to add the connector.

The listing also explains who is behind it. Owkin says that it builds AI agents for biology with two aims: to accelerate drug discovery and to de-risk clinical trials. That description is Owkin's own claim about its work, and both aims overlap with what Miriam's group does.